**Why did a tool call stop under the `auto` policy? (Claude Managed Agents, Ruby)**

Choosing the `auto` permission policy for an agent's tools doesn't rule out pauses. When `auto` reaches no determination, the call waits for your decision, as calls also do under `always_ask`. A Ruby program watching the beta session stream can log which tool is involved through `event.name` on `:"agent.tool_use"` or `:"agent.mcp_tool_use"` events. The pause itself shows up as `event.evaluated_permission` equal to the Symbol `:ask`.

```ruby
stream.each do |event|
  case event.type
  in :"agent.tool_use" | :"agent.mcp_tool_use"
    if event.evaluated_permission == :ask
      puts "#{event.name} is paused (event #{event.id})"
    end
  else
    # ignore
  end
end
```